**"Which seat did I book?" returns the whole season**

A community theatre's box-office assistant has a single tool, `get_all_orders()`. When a patron asks about one booking, every order of the season pours into Claude's context and is billed as input tokens.

Tool design is a cost lever on the Claude API. Narrow accessors are cheaper than broad data-dump tools: `get_policy(claim_id)` is preferred over `get_all_policies()`, because it returns only the record in question. Tools that must return lists should accept `limit`, `fields` and `date_range` parameters. For the theatre, the tool set becomes:

```
get_order(order_id)
list_orders(limit, fields, date_range)
```

The model can then request one order, or a few fields for one weekend's shows. Narrower tools can mean extra fetching turns, so the redesign should be validated on an eval, and since it edits `tools` it is best rolled out to new conversations.